**Q: We've set permission rules for Claude Code centrally, but engineers keep adding their own rules in their repos, and some have custom hooks too. Is there a way to say "only ours count"?**

Two Claude Code managed settings do this, one for permission rules and one for hooks:

```json
{
  "allowManagedPermissionRulesOnly": true,
  "allowManagedHooksOnly": true
}
```

When `allowManagedPermissionRulesOnly` is `true`, only the permission rules from managed settings apply, and neither users nor projects can add their own. When `allowManagedHooksOnly` is `true`, only managed and admin-approved hooks run. Both belong in managed settings, the top-priority tier delivered from the Claude Enterprise admin console or deployed to devices by IT.